Both report endpoints of the Usage and Cost API, `/v1/organizations/usage_report/messages` and `/v1/organizations/cost_report`, return only finished time buckets. A time bucket is the fixed interval over which data is aggregated, and it is withheld until it ends. The current UTC minute, hour or day is therefore missing from results. Cost data is daily, so each UTC day appears after it closes, and the most recent day can still be incomplete. This API is legacy and supported for Claude Console organizations; new integrations should use the Usage and Cost Analytics API, which is in beta.